**The sticky routing record**

Sticky routing, which sends later requests of a conversation straight to the fallback model that answered, relies on a small record: a hash of the conversation's start and the model's ID. The content itself isn't stored. Under zero data retention (ZDR), or with customer-managed encryption keys, no record is made at all, which leaves those requests without sticky routing. The feature is part of server-side fallback, in beta on the Claude API.